Afraid that any update would break his warehouse inventory assistant, a developer copied the source of the Anthropic C# SDK into his own repository and froze it. He now maintains a private fork of a library that he only meant to call.

The fork guards against a risk that the SDK's release policy already addresses. Backward compatibility is taken seriously in the Anthropic C# SDK, so that developers can rely on a smooth upgrade experience. The package generally follows Semantic Versioning (SemVer), where breaking changes belong in major versions. Minor versions may break compatibility in two cases: internals that are technically public but not intended or documented for outside use, and changes not expected to affect the vast majority of users.

He can delete the copy, reference the published package, and test each upgrade:

```bash
dotnet add package Anthropic
```